**I know exactly how my landing page should look. How detailed can a design brief for Claude Opus 4.8 be?**

It can be very detailed, because Claude Opus 4.8 follows explicit specs precisely. A concrete alternative is a reliable way to override its default cream-and-serif style. A spec can cover visual direction, exact hex palette, typography, corner radius, spacing, the order of page sections, and button hover transitions. These lines come from a brief for a cold, monochrome supplement-brand page:

```text
Use 4px corner radius consistently across cards, buttons, inputs, and media frames.

Buttons should be flat and precise, with subtle hover changes using transition: all 160ms ease out where brightness and border contrast shift slightly rather than using dramatic motion.

Color palette should stay within this range:
#E9ECEC, #C9D2D4, #8C9A9E, #44545B, #11171B.
```